**Unapproved versus switched-off MCP servers in a project**

A project-scoped MCP (Model Context Protocol) server, one defined for everyone who clones a project, may still be awaiting your approval in Claude Code. In that state, `claude mcp list` reports ``⏸ Pending approval (run `claude` here and approve when asked)``. A different case is a server turned off for the project because it appears in the project's `disabledMcpServers` list. You can turn it back on with the in-session `/mcp` command, and until then the listing reads `⊘ Disabled for this project (re-enable via /mcp)`.